Scrolling through the list of monitoring vendors in the Claude Console, a developer at a bakery-ordering app can't find the small regional one that her company pays for. She assumes that Claude's traces can't go there.

They can, as long as the vendor has an OTLP/HTTP endpoint that accepts protobuf at an HTTPS URL on port 443. When adding an OpenTelemetry destination, which tells the Claude API where to send spans and how to authenticate, she sets **Provider** to **Custom**. She then fills in the **OTLP endpoint URL** and the **Request headers**, plus the **Traces endpoint URL** if the vendor receives traces somewhere other than the endpoint URL plus `/v1/traces`.

Had her vendor been listed, selecting it would have swapped those three fields for that platform's own details, such as an API key.